**I'm the Primary Owner and engineering says it's my turn in removing our Claude Enterprise MCP tunnel. What do I click?**

Open the tunnel's page from **Organization settings > Tunnels** (https://claude.ai/admin-settings/tunnels) in claude.ai. Either an Owner or a Primary Owner can do this.

Start with the tokens, because archiving leaves them unrevoked. Go through both **Connect tokens** and **Setup tokens**, open the three-dot menu on each token, and choose **Revoke**.

Then open the three-dot menu at the top of the page and choose **Archive**. Be certain before you do: archiving is permanent, and it disconnects the tunnel's clusters and hosts. Engineering should already have stopped the tunnel stack on every install by this point.